Disable Hardware Acceleration is an option in Claude Desktop under Help > Troubleshooting. Unchecking it turns hardware acceleration back on. This became relevant in v20.24353.0, released 2027-01-05, which changed the app on most Windows PCs to switch hardware acceleration off after three graphics crashes in quick succession.